**Editing an agent, then reading its versions**

An agent in Claude Managed Agents (beta) can be modified after it has been created, and its versions can be read through the SDK. Besides creating, retrieving, listing and archiving agents (archiving is permanent, and there is no delete), a developer has one call for making a change and one for listing versions. In Go these are `Agents.Update` and `Agents.Versions.List` under `client.Beta`. In Python and TypeScript they are `client.beta.agents.update` and `client.beta.agents.versions.list`.